Canopy's frontend stack, as fixed by the build plan in Anthropic's archived `riv2025-long-horizon-coding-agent-demo` repository, starts with React 18 for component-based UI development and Vite 6 as the build tool. Styling uses Tailwind CSS v4 through the `@tailwindcss/vite` plugin, and React Router v7 handles client-side navigation. State management is divided: React Context with `useReducer` holds complex state, and React Query holds server state. Canopy is the JIRA-like sample app that the demo's coding agent is told to build.